**Q: Say my user is still staring at the "approve this tool?" dialog, and meanwhile a teammate approves the same call from a different client. Does the dialog just hang there?**

With the reference custom tool loop for Claude Managed Agents (beta, TypeScript SDK), an allow ends a prompt that is still open for that call. The loop treats the first processed `user.tool_confirmation` event for a call as the decision, whoever sent it. If your teammate's confirmation with `result: "allow"` is processed first, the call is approved and your user's answer is no longer needed.

The dialog itself lives in `approvedByUser`, the function you write to ask a person about a call. In this loop it is called as `approvedByUser(call.name, call.input, signal)`, where `signal` is an `AbortSignal`, and it should stop when that signal aborts.